A new password is one more thing to ask of someone at registration. When a product's audience already uses Claude, the developer can drop that request and accept the Claude account instead, both for creating an account in the product and for logging in afterward. The feature to build on is Signing in with Claude. It is part of Claude Platform OAuth, a beta service that can change during the beta and might not be ready for a production deployment.